# Troubleshooting `claude plugin eval`: four messages and their fixes

These entries cover messages from Claude Code's plugin testing command, which runs a plugin against eval cases and grades the results.

## "a plugin's permission hook approved calls" / "tried to allow calls"

*Cause:* The permission hook in question is a mod. It returned `allow` for tool calls that the eval run's own permission check had not allowed.

*Fix:* Change the mod's `tool.check` handler so it stops allowing those calls, then repeat the suite.

## `--json output path must end in .json`

*Cause:* The argument following `--json` is read as the output path, and the target was placed there.

*Fix:* Name the target first, or supply `--json` with an explicit `.json` path.

```bash
# Fails: "." is read as the output path
claude plugin eval --json .

# Works
claude plugin eval . --json
```

## "ended on an API error and scored 0 without grading"

*Cause:* For at least one run, the last request got an HTTP error back from the API, for instance a plan usage limit or a rate limit. This warning is written to stderr.

*Effect:* The run has score 0 and no grader results. The exit code is non-zero regardless of the scores or the `--threshold` setting.

*Fix:* Resolve the cause that each affected run's error reports and run the suite again.

## "mock call budget exceeded"

*Cause:* The run made more calls to `type: agent` mocks, which stand in for the plugin's MCP tools, than its budget permits. The first call over the budget aborts the run with score 0.

*Fix:* Increase `max_turns` in the case when the skill makes many calls to agent mocks.